Attaching a plugin is the admin step that makes an uploaded plugin available to Claude Tag in channels, and it can be done two ways. To use a bundle, open the bundle's page from the **Bundles** tab under **Claude's access**, select **Add**, then **Plugin**; a bundle's plugins apply wherever that bundle applies. To cover all of Slack, add the plugin from the **Skills and plugins** tab, which is also under **Claude's access**. A plugin here means a package of one or more skills.